Switching off **Require SSO for Claude** or **Require SSO for Console** relaxes enforcement of single sign-on (SSO) but does not remove it. The connection to the organization's Identity Provider stays in place, and users of the Claude Team plan, Enterprise plan or Claude Console organization may pick either "Continue with SSO" or "Continue with email" when logging in. Fully disconnecting SSO is a different action, **Delete connection**, and that one can't be undone.